Features that aren't yet `active` can mean several things for a customer applying to Anthropic for Enterprise Frontier Safeguards (EFS). The application could have been declined, which the retrieved user profile might not show, so the platform checks with the customer directly. Anthropic could also have approved it while the customer's own part remains undone. `storage`, `cmek` and `human_review_exemption` all become `active` only after approval and after the customer accepts the EFS terms in the Verification Portal.